Phrases like "pans across", "static hold" and "slowly zooms in" are kept out of prompts under the QuickDesign skill, part of the quickdesign plugin in the anthropics/claude-plugins-community repository. Its explanation is that such camera-motion verbs lead to defects: they replace the breathing, head turns and gestures the model would generate unprompted with mechanical-feeling motion. The warning concerns Seedance 2.0 Reference-to-Video (`seedance-2.0-r2v`).